The Ravio MCP, which connects Claude to Ravio's compensation benchmarks and to a user's pay and salary bands, includes four deletion tools in its Claude marketplace listing:

```
delete_band_group
delete_band_location
delete_bands
delete_scenario
```

The first three names refer to band groups, band locations and bands. The last one has a counterpart in `create_scenario`, so scenarios have both a creation tool and a deletion tool.